**Q: My MCP tool has a `name`, a top-level `title`, and another `title` inside `annotations`. Which one is meant to be displayed?**

The top-level `title` wins. Under the Model Context Protocol (MCP) specification, version 2026-07-28, the display name precedence for a tool is `title` on the `Tool`, then `annotations.title`, then `name`. The `title` in `ToolAnnotations` is an optional human-readable title for the tool.

```json
{
  "name": "list_users",
  "title": "User List",
  "inputSchema": { "type": "object", "properties": {} },
  "annotations": { "title": "All Users" }
}
```

Here the display name is "User List". Without the top-level `title`, it becomes "All Users", and without either title it falls back to `list_users`. Like every annotation, `annotations.title` is a hint and is not guaranteed to describe the tool faithfully.